**Order of starts and stops in an overlapping Compose change**

A Claude Enterprise MCP tunnel on Docker Compose runs a proxy (`mcp-proxy`) and a tunnel client (`tunnel-client`). To change a single host without a gap in service, a second Compose project is started from the same directory, and the first is stopped only later. The method is open to an install that meets four conditions, covering the tunnel client limit, the services in `docker-compose.yaml`, the settings in that file and the Docker network that the MCP servers use. Any other install deploys the change with a gap.

Below, `NEW` and `OLD` are shell variables holding the two project names. The new proxy comes up by itself:

```bash
docker compose -p "$NEW" up -d mcp-proxy && sleep 5 && docker compose -p "$NEW" logs mcp-proxy
```

Nothing else starts until that output contains `mcp-proxy listening`. The new tunnel client follows:

```bash
docker compose -p "${NEW:?}" up -d && sleep 5 && docker compose -p "$NEW" logs tunnel-client
```

Its connection opens the overlap, during which a member's call can reach either project. The log must show `relay authenticated`, without an `at capacity` line, for the procedure to continue.

Shutdown of the first project runs in the opposite order, tunnel client first. Once the new project has passed its test with tool calls from Claude, the final command begins:

```bash
docker compose -p "${OLD:?}" stop tunnel-client && docker compose -p "${OLD:?}" down
```

The tunnel client stops accepting requests and allows open calls up to 60 seconds, and `down` then removes the project. The rest of that command records the new project's name in `.env`.